A forecast of 70% for San Francisco's March 2024 Prop A landed close to the actual 70.38%, and a forecast of 81.3% Democratic for the 2024 presidential vote compared with an actual 83.8%. Both came from models whose knowledge cutoff was October 2023, running inside Sim Francisco, a Claude Opus 4.8 Build Day hackathon project that also stays within a couple of points of prediction markets such as Kalshi and Polymarket. According to Anthropic, the project is independent, election forecasting serves as its example, and Anthropic is not endorsing AI-simulated election predictions as a use case.